**Full tiles and full entry bundles: the cacheable part of the log**

Full tiles (Merkle hashes) and full entry bundles (leaf bytes) are the only immutable responses of the Access Transparency transparency log, a beta feature of the Compliance API. They never change and arrive with `Cache-Control: private, max-age=604800, immutable`. Caching them is allowed for the requesting client alone. All responses from these endpoints are marked `private` and include `Vary: x-api-key`, so a shared cache must not be placed in front of them.